**How `!fast` affects a Claude Tag thread's model**

The `!fast` command in Claude Tag (Claude in Slack) turns on fast mode for a thread, and it can change the thread's model too. If the thread is on anything other than an Opus model, a Sonnet model for example, `!fast` moves it to the newest Opus model among those the organization allows. The move outlasts fast mode: after `!fast off`, the thread keeps running on that Opus model.

```
@Claude !fast
```